An onboarding trainer keeps curated collections of example calls in Zoom and wants an internal page that shows a given person's collection to new hires. Her developer needs the right permission name.

The classic OAuth scope list in the Zoom plugin for Claude, found in the anthropics/knowledge-work-plugins repository, has two candidates in its Zoom IQ group: `iq_playlist:read` and `iq_playlist:read:admin`. A scope is a named permission that an app requests, and both of these carry the same description, "View all playlists information". Each is associated with a single API, Get a user's playlist, along with its version marked [Deprecated].

The developer requests one of the two scopes and calls Get a user's playlist to fill the page. The Zoom IQ group lists only these two read scopes for playlists.